A mobile app testing service runs its test agents on Claude Managed Agents. To be safe, the developer routed every call through one limiter set to 300 calls per minute, and now the results screen lags because status lookups wait behind session setup.

Claude Managed Agents has two rate limits, each applied per organization:

| Operation | Limit |
| --- | --- |
| Create endpoints (for example, agents, sessions, and environments) | 300 requests per minute |
| Read endpoints (for example, retrieve, list, and stream) | 1,200 requests per minute |

The single limiter holds reads to a quarter of what is allowed. Two limiters solve it: 300 per minute for create calls and 1,200 per minute for read calls, each counted across the whole organization. Both limits are separate from the Messages API rate limits, so Messages API calls don't belong in either limiter.